Common Room's connector for Claude can build prospect lists, which are lists of potential customers. Its Claude marketplace listing says that these lists are made up of net-new companies and names four criteria for assembling them: industry, size, tech stack, or location. A user could, for example, ask Claude for a list of net-new companies in a particular industry or a particular location.